# Feature Specification: Branching and Editing in a Chat App on Claude Mythos 5.2

**Background.** The app stores Claude Mythos 5.2's thinking blocks and returns them through the Claude API. The model runs a prefix check, confirming that `system`, `tools`, and the messages before each block are unchanged. With `prefix_mismatch_behavior` unset, a failed check on this model is a 400 error.

**Duplicate chat.** Copy the whole history to a new record, possibly owned by a teammate. This is allowed. The check reads content only, so a different session, ID, or user has no effect, and a fork with the same content passes.

**Branch from turn N.** Keep turns 1 to N as they are and discard the rest. This is allowed. Leaving out the newest thinking blocks is permitted, and the kept blocks still have their original prefixes.

**Edit an old message in place.** Not allowed while thinking from later turns is sent. Changing an earlier message counts as a change whatever its role, and so does inserting, moving, or deleting one. Implement editing as a branch that ends at the edited message.

**Hide one turn's reasoning from the request.** Not allowed for a turn in the middle. Although thinking blocks aren't compared as content, each one after the first must come after the same thinking block as when Claude produced it. Removing the oldest, the newest, or all of them is acceptable.

**Clean up assistant text before storing.** Not allowed. Modifying text that precedes a thinking block in its own message invalidates that block.

**Ship new tool wording.** New conversations only. A single changed word in a tool description is enough to fail the check for existing thinking.